Showrunners using a writers'-room tool change the rules as a season develops: a character is written out, or the tone turns darker. The tool pushes these notes into live sessions on Claude Fable 5. Its developer is testing Claude Fable 5.2 and Claude Mythos 5.1 and needs to know whether the notes will still be accepted.

They will. In Claude Managed Agents, the notes are `system.message` events, which append system-level context for the current turn and all later turns. The event works only on certain models, and these six are all on the list: Claude Fable 5, Claude Fable 5.1, Claude Fable 5.2, Claude Mythos 5, Claude Mythos 5.1 and Claude Mythos 5.2.

The check applies to the agent's primary model. With an unsupported primary model, such as Claude Sonnet 5, the event is rejected with a `model_does_not_support_mid_conversation_system` validation error.